`owner/repo` is the Claude Tag Bundle repository entry form that names one repository on github.com, with `owner` being a GitHub organization. Both the write access list (`repositories`) and the read-only list (`read_only_repositories`) take it. The other forms, `owner/*`, `host/owner/repo`, and `host/owner/*`, are taken by the write access list alone. These forms apply in the Claude Tag API, in beta for Claude Enterprise organizations only.